**Worked example: one account through the Leadfeeder plugin for Claude**

Suppose a salesperson has the Leadfeeder plugin installed in Claude and follows one company, Acme, from website visit to saved account.

She opens with "what should I work on today". That request matches the `daily-visitor-brief` skill, which builds a prioritised daily brief of the companies that visited her website. The companies come from Leadfeeder and are ranked by ICP (ideal customer profile) fit and engagement signal. In this example, Acme appears in the brief.

Wanting more detail, she asks for research on Acme. The `visitor-company-brief` skill produces a deep, structured brief on that single named company: firmographics (descriptive facts about the company), engagement history, contacts on file, recent intent signals and a recommended next move.

Her next question is whom to approach. The `find-my-buyer` skill identifies the best 1–5 contacts at Acme, ranked by Buyer Persona fit and visit identification. It also gives a buying-committee coverage read, which shows which departments are covered.

Having picked a contact, she prepares a personalised message. The `outreach-companion` skill pulls visit context and recent signals for the named contact or company and returns structured talking points.

To finish, she types "tag Acme as Hot Lead" and "add Acme to my DACH-Enterprise list". Both belong to the `add-to-pipeline` skill, which tags a company, adds it to a list in Leadfeeder, or does both.